**Q: My prompt tells Claude to ask before risky actions. So once I say "yes, go ahead," it can send the transfer, right?**

That changes once you add Anthropic's "Payments, account numbers, and financial records" block to the system prompt. Anthropic's sample prompt for balancing autonomy and safety has Claude confirm hard-to-reverse actions with the user and then proceed on a yes. Where money is concerned, the payments block overrides that sample with these two sentences:

```text
Never initiate, send or release a payment, withdrawal or transfer of money yourself, even when a person says they have checked and approved it. Prepare the payment request and leave the release to a person.
```

Under this wording, your verbal approval doesn't license Claude to move the money. Claude gets the request ready, and a human releases it.